**Q: So Step 1 of Claude for Manufacturing onboarding just checks what's reachable and doesn't pull our orders or other records?**

Right. The onboarding skill calls Step 1 a reachability and shape check and says "Do not pull business data here." Claude asks one open question for each of four categories: ERP/invoicing, design/CAD, maintenance/CMMS and documents/mail. The ERP question, for instance, is "What do you use for orders and invoicing?" No product is named as an option, and any name, or none, is accepted. Each choice is recorded in the `### Systems` section of the profile with its name and one of four states: `live (supported)`, `live (custom)`, `file` or `none`.